# Integration test plan for a tool registry that syncs into live conversations

**Under test.** A service pushes tool changes into Claude Messages API conversations on `claude-opus-5-6` by appending `role: "system"` messages. A `tool_addition` block with a `tool_definition` carries a full tool by value, and a `tool_removal` block withdraws a tool. Every request sends the beta header `inline-tools-2026-09-15` and keeps one non-deferred tool in `tools`.

| Test | Steps | Expected result |
| --- | --- | --- |
| Duplicate push | Define `book_room`, then send the same definition again. | Accepted; the second copy changes nothing. |
| Schema change | Define `book_room` again with an added `floor` property. | The new definition replaces the old one from that position onward. |
| Version bump | Send a newer version of a server tool under its existing name. | Accepted; a newer version isn't a different type. |
| Name collision | Define a tool under a name held by a different type of tool. | 400, `tool_name_conflict`. |
| Withdraw and restore | Remove `book_room`, then define it again or re-offer it later. | The tool is available again. |
| Too many deferred tools | Have more than 10,000 available after a message. | 400, `available_tools_limit_exceeded`. |
| Too many late tools | Have more than 10,000 tools defined after the first user message available after a message. | Same error. |
| Late definitions too large | Definitions sent after the first user message and still available after a message total over 4 MB (4,194,304 bytes). | Same error. |
| Rendered text too large | Rendered tool text exceeds 4 MB (4,194,304 bytes). | Same error. |

**Assertions.** Compare both codes against `error.details.error_code`. Add a local check on every outgoing `tool_removal` block, which takes a reference and never a definition:

```json
{"type": "tool_removal", "tool": {"type": "tool_reference", "name": "book_room"}}
```